Mirroring the self-view is something a Zoom app can request in just one Layers API mode, and only from v5.13.5 onward. The partner-built Zoom plugin's camera mode example marks the option "N/A" for immersive mode, which controls the entire meeting view, and "Yes (v5.13.5+)" for camera mode, which affects the user's own camera feed. The option is named `cameraModeMirroring`, and the example passes it as one property of the object given to `zoomSdk.drawParticipant`:

```javascript
cameraModeMirroring: true
```